**The Zoom OAuth refresh response**

A Zoom OAuth refresh response carries three fields: a new `access_token`, a new `refresh_token` and `expires_in`, the access token's lifetime in seconds. In the token-lifecycle guide of the partner-built Zoom plugin (anthropics/knowledge-work-plugins), `expires_in` is 3600, which is 1 hour. The guide's middleware example turns that value into an expiry time in milliseconds and stores it as `now + (expires_in * 1000)`, where `now` is `Date.now()`.

```
{
  "access_token": "def456",      // NEW access token
  "refresh_token": "uvw012",     // NEW refresh token
  "expires_in": 3600
}
```